To find out whether comments and documentation still match what the code really does, a user of the PR Review Toolkit plugin can type a prompt such as "Are my code comments accurate?" The request triggers a documentation review, which is carried out by the plugin's Comment Analyzer agent, whose focus is comment accuracy.